A platform engineer wants her company's reporting agent to run its model in the United States by default, while keeping the option to choose differently for one test run. She had considered maintaining two copies of the agent.

Claude Managed Agents handles both needs with one agent, as shown in the Claude Cookbook recipe "Data residency: pin an agent's inference geography" (July 2026). She pins the agent to US-region inference with `model.inference_geo`, then confirms the pin on a session. The workspace also has an `allowed_inference_geos` policy, and the recipe covers working with it, so she should take that policy into account when setting the pin. For the one-off run, `agent_with_overrides` overrides the geography for a single session, which makes the second copy of the agent unnecessary.